Farah handles internal support tickets for an engineering department that uses Claude Code on the Anthropic API. One developer reports that Fable is missing from the list of models, and a contractor from another organization mentions seeing it listed but grayed out.

The two symptoms have different causes. On the Anthropic API, a Fable model appears in the `/model` picker unless the `availableModels` setting or organization model restrictions exclude it. For the missing entry, Farah looks at those two controls.

A grayed-out row means that the organization can't use Fable at all, for example under zero data retention. In that case the row stays in the picker with a note on why, so the contractor can run `/model` and read the reason there.